Marcus's Rust server was answering tool calls from Claude for Desktop until he added a line to see when requests arrived. After that one edit, the server stopped working.

```rust
// Breaks a STDIO server
println!("Processing request");
```

His program is a STDIO-based Model Context Protocol (MCP) server, one that exchanges JSON-RPC messages with its client over standard input and standard output (stdout). Rust's `println!()` and `print!()` macros both write to stdout. Any text they emit corrupts the JSON-RPC messages and breaks the server, so a STDIO-based MCP server in Rust must never use either macro.

Marcus removes every `println!()` and `print!()` call and sends diagnostics to stderr with `eprintln!`, or through a logging library that writes to stderr or files. The ban applies to STDIO servers; an HTTP-based MCP server can log to standard output.